**Q: Claude Code interviewed me about a feature and wrote `SPEC.md`. Do I just say "go build it" in the same conversation?**

Start a fresh session and build from the file there. Once `SPEC.md`, the spec assembled from your interview answers, exists, a new Claude Code session gives the build two things: a clean context and a written definition of done.

You might expect the same conversation to be the better choice because it holds the whole discussion. The interview, however, runs until your answers add up to a spec, and that spec is now written down for the new session to work from.

Keep the file after the build begins. `SPEC.md` is also what you point a reviewer at later, when the work gets checked.